**We're moving our agent from a Haiku executor to Opus. I planned to carry over the loop as is, advisor reminder included. Any catch?**

Remove the reminder, or switch it off whenever the executor is an Opus model. The executor is the model doing the task, and with Claude's advisor tool (beta, header `advisor-tool-2026-03-01`) it can ask a higher-intelligence advisor model for guidance. The mid-conversation nudge, a user message reminding the executor that it hasn't consulted the advisor yet, is aimed at Haiku executors. When Anthropic tested it on Opus executors, task pass rates fell slightly, so the guidance is not to nudge them. The roughly 7 percentage-point gain you may have in mind was measured on Claude Haiku 4.5 and did not appear on Opus.